**Q: Some of our help articles are pretty old, honestly. We still want Claude to answer from them, but can we flag them as possibly outdated without editing the article text?**

Put the warning in the `context` field of the article's document block. In the Claude API's citations feature, `context` holds information about a document that Claude can use but won't cite, and a staleness warning is one good use of it. The Claude Cookbook citations notebook does this for the loyalty program article of PetWorld, a made-up company:

```python
"context": "WARNING: This article has not been updated in 12 months. Content may be out of date. Be sure to inform the user this content may be incorrect after providing guidance.",
```

That note states the article's age and also asks Claude to tell the user, after giving guidance, that the content may be incorrect.